**How to register a customer with the Claude API's Create User Profile endpoint**

A platform that calls Claude on behalf of its own customers can register each customer as a user profile. The call is `POST /v1/user_profiles`, and its response carries an `id`, such as `uprof_011CZkZCu8hGbp5mYRQgUmz9`, that the platform sends on the requests it makes for that customer.

1. Put your API key in the environment variable `ANTHROPIC_API_KEY`. The request below passes it as a bearer token in the `Authorization` header.
2. Add `Content-Type: application/json` and `anthropic-version: 2026-10-21`. This form of the call carries no beta header.
3. Build the body. `name` and `metadata` sit at the top level. The customer's `account_status`, `country`, `entity_type`, `onboarded_at` and your own `reference_id` belong inside `external_user_details`, where every field is optional.
4. Send the request.

```bash
curl https://api.anthropic.com/v1/user_profiles \
    -H 'Content-Type: application/json' \
    -H 'anthropic-version: 2026-10-21' \
    -H "Authorization: Bearer $ANTHROPIC_API_KEY" \
    -d '{
          "external_user_details": {
            "account_status": "active",
            "country": "US",
            "entity_type": "business",
            "onboarded_at": "2024-11-02T08:15:00Z",
            "reference_id": "user_12345"
          },
          "metadata": {},
          "name": "Example User"
        }'
```

5. Save the `id` from the 200 response next to your own record of the customer. The value `user_12345` is your reference for the customer, while the `uprof_` value is the one that goes on later requests.

One exception applies to step 3. The legacy beta headers `user-profiles-2026-03-24` and `user-profiles-2026-08-18` do not accept `external_user_details`. They take a top-level `external_id` instead, and `user-profiles-2026-08-18` also takes `external_user_onboarded_at`.